**Locked out of the Claude Science desktop app and I need a figure today. Where is it?**

Files the standalone Claude Science app saved to your projects are ordinary files on the computer or server where you used it. Search the **orgs** folder for one word from the file's name, such as "figure". On Mac or Linux, this terminal command lists each match's path:

```
find ~/.claude-science/orgs -iname "*figure*"
```

On a Mac, paste a path into **Go > Go to Folder** in Finder. On Windows, paste `%USERPROFILE%\.claude-science\orgs` into File Explorer's address bar and search for `*figure*`. If you chose another data location, search its **orgs** folder too. Copy the file and leave the original untouched. This method finds files only, not chats.